On powder days, a ski resort's lift-and-weather chatbot handles many times its usual load, and Claude Opus 5 has absorbed those peaks without trouble. The developer intends to flip all guests over to `claude-fable-5-2` on Friday, reasoning that the account's usage tier isn't changing.

The tier staying the same doesn't mean the capacity does. Claude Fable 5.2 has a rate limit of its own, separate from the one that applies to Claude Opus 5, and its token limits are lower at each tier. Headroom observed on `claude-opus-5` is not evidence of headroom on the new model.

Before any production traffic moves, the developer checks the organization's rate limits for Claude Fable 5.2 and compares them with the token volume of the busiest powder morning on record. The Friday switch goes ahead only once those numbers have been reviewed.